**A token count that leaves out the advisor**

A preflight count for a Claude request with the advisor tool (beta, `advisor_20260301`) reflects just one thing: the input tokens of the executor model's first iteration. It says nothing about what the stronger advisor model will read. To approximate that, send the identical messages to the counting endpoint a second time and swap `model` for the advisor model, for example `claude-opus-5-6`. The result is only rough. The endpoint is `POST /v1/messages/count_tokens`, reached in TypeScript by `client.beta.messages.countTokens()`, in Python by `client.beta.messages.count_tokens()`, and from the CLI by `ant beta:messages count-tokens`.